**I read through our whole request builder and found no line that rewrites history. Can I declare us safe from the preserved-thinking check on Claude Fable 5.1?**

Not yet, because your code is only one place where a change can come from. On Claude Fable 5.1, the Claude API requires the system prompt, tool set and earlier messages to match what each replayed `thinking` block recorded, and indirect changes count. Check three more things. The bytes behind a URL in the conversation can change while the URL stays the same. An unpinned MCP tool list can differ from one request to the next. A proxy can alter earlier turns, the system prompt or the tools on the way through. Any of these means that your harness needs a preserved-thinking migration.